**Does sending `metadata` overwrite all the metadata on a Claude API user profile?**

*I've been reading the whole map, editing it and sending it back, dropping the keys I want gone. The dropped keys are still there. Why?*

Because `metadata` is merged into what is stored, not swapped for it. On the beta Update User Profile endpoint, `POST /v1/user_profiles/{user_profile_id}`, the parameter is a map of string key-value pairs. Keys you provide overwrite existing values, and keys you leave out remain unchanged. To remove a key, set its value to an empty string.

```json
{
  "metadata": {
    "plan": "pro",
    "old_tag": ""
  }
}
```

With these illustrative keys, `plan` is set to `"pro"`, `old_tag` is removed, and any other stored key is kept.